**`/docs:<skill>` in Claude Code**

`/docs:<skill>` loads a skill from an MCP server that was added to Claude Code under the name `docs`. Enter it at the Claude Code prompt, with the skill's name in place of `<skill>`. When a check fails, Claude Code names what failed: the size, the checksum (the `digest` value in the skill's `skills/list` entry), or the header (the frontmatter of `SKILL.md`).

```text
/docs:<skill>
```